The egress allowlist in Claude Desktop on 3P matters for file exchange when a managed MCP server keeps its files at an `https` address on another host. The administrator adds that host to the allowlist by its full name. The addition has a side effect: Claude's shell commands and Web Fetch can then reach the same host. In Claude Desktop 19.56994.0 or later, `main.log` in the logs directory names a file's host when the app refuses it.